A fix for history edits is shown to work when two results hold together on the test slice of conversations. First, the Claude API reports zero `prefix_binding_mismatch` entries, which mark `thinking` blocks whose preceding conversation changed on preserved-thinking models such as Claude Mythos 5.1. Second, the eval score differs from the original harness's baseline (Arm 1) by no more than noise. Together these define the goal for Arm 3, the `drop_block` run of the repaired harness in the three-arm protocol.